Priya runs data-cleaning scripts on a shared Linux workstation. One afternoon she asks Claude Code to run a script, and nothing executes. Instead she sees a line reading `The sandbox could not create <dir>, a folder it must protect from the command, because the temp disk is full`, with a real folder path in place of `<dir>`.

The message points at storage, not at her script. Claude Code's sandbox needed to create a folder that it shields from the command, and the disk holding temporary files had no room for it. Rewriting the script would not address that.

Priya's fix has two steps. She first clears space on the temp disk, or repairs the disk if it is faulty. Then she asks Claude to run the same command again. This recovery applies in the Claude Code CLI, the Desktop app and cloud sessions.